`getUserHelper()` and `getSessionInfo()` cover user management and user lookup in the Zoom Video SDK for Windows. The user helper kicks a user with `removeUser(user)` and makes a user the host with `makeHost(user)`. The session object returns the local user through `getMyself()` and the other participants through `getRemoteUsers()`.

```cpp
sdk->getUserHelper()->removeUser(user)
sdk->getUserHelper()->makeHost(user)
sdk->getSessionInfo()->getMyself()
sdk->getSessionInfo()->getRemoteUsers()
```